**Questions and Answers on Scale-Stage Challenges**

*Which challenges does Anthropic's "The Founder's Playbook: Building an AI-Native Startup" name for the Scale stage?*
It names four for this stage, which comes after Idea, MVP and Launch: delegating the operational layer, scaling technical operations, scaling organizational functions, and building a go-to-market (GTM) function.

*What is the core problem in delegation?*
Some institutional knowledge sits only in the founder's head or in workflows nobody has written down. The guide says the fundamental task is to identify that knowledge and codify it into documented, auditable, transferable systems.

*How does technical work change?*
Customers begin asking whether the organization can be a dependable infrastructure partner, so the challenge moves from the codebase to what is built around it. The guide points to support infrastructure, documentation and reliability guarantees. Larger-scale customers and institutional buyers signing multi-year contracts expect these before they sign, and they hold the company to them once the contract is in place.

*Can a very small company skip functions like payroll and legal?*
Generally not. The guide says a Scale-stage company generally needs hiring, payroll, accounting and legal operations regardless of how many people are running it. It also has to grow functions such as financial reporting, compliance monitoring, contract management and customer support.

*Does go-to-market require a big team?*
According to the guide, it does not have to be large to be effective, and the same AI infrastructure that built the product can bootstrap it. A legitimate GTM motion does require new systems and processes, along with a brand voice and story that can reach individual users as well as investors and enterprise buyers.